Anthropic support is the channel through which data access gets enabled on Claude for Education. Primary Owner Data Exports, Audit Log and Thumbs Feedback are all disabled by default, but Anthropic recognizes that universities may have legitimate needs to access data. In those situations the Primary Owner, the person designated by the university's organization to manage accounts and data, must reach out to support to request and enable access.